A baseline that already sits close to the top of the scale leaves little for an eval to reveal. Even the best possible change to the Claude-powered app can only close the gap up to the ceiling, and when that gap is narrower than the eval's noise floor (its paired-difference confidence interval half-width), no real in-scope improvement can be demonstrated. The `/claude-api hillclimb` workflow measures this gap before round 1 as ceiling minus baseline and names it headroom.